**Q: Our tool definitions live in a shared package that another team owns. Do I need them to edit `run_tests` before I can deliver its results later on the Claude Messages API?**

You don't. With async tools, the slow tool's `name`, `description` and `input_schema` stay exactly as they are. A call becomes async through the way your application answers it: the first `tool_result` for that call carries `status: "running"`.

```json
{ "type": "tool_result", "tool_use_id": "toolu_01", "content": "Started job 12. The tests are still running.", "status": "running" }
```

The change therefore belongs in the code that builds tool results, and that code later sends a second `tool_result` for the same call. The `tools` array does need one addition, separate from `run_tests`: the wait tool, `{ "type": "wait_20261101", "name": "wait" }`.